"Will we get three reports at once when I switch it back on?" asks the owner of a climbing gym. The agent that summarizes membership numbers every Monday has been on hold for three weeks, and the developer is about to restart it on a Wednesday.

No burst will come. The summary runs as a scheduled deployment, the cron-driven agent feature of Claude Managed Agents (beta, `managed-agents-2026-04-01`). Restarting a paused one takes a single Python SDK call:

```python
client.beta.deployments.unpause(deployment.id)
```

Unpausing clears the deployment's `paused_reason` and resumes from the next scheduled occurrence, which here is the coming Monday. Triggers missed during the pause are not backfilled, so the three skipped Mondays never fire. If the owner wants a summary before Monday, the developer can call `client.beta.deployments.run(deployment.id)`, a manual run that creates a session immediately.